**Q: After I update a Claude Tag Slack channel, do I just get a success flag back, or something I can use?**

You get the channel itself. The Claude API's beta Update Slack Channel endpoint (`POST /v1/organizations/claude_tag/slack_channels/{id}`) returns a `BetaClaudeTagSlackChannel` object, which represents a Slack channel that has been set up for Claude Tag.

That object type can describe settings in two ways. It carries the settings that the channel stores, or, with `include_inherited`, the settings that apply in the channel. The difference matters because a channel can inherit a setting instead of storing it, which is what happens after you clear a setting by sending `null` in an update.